**Q: Which platforms support Enterprise Frontier Safeguards, and who runs it on the clouds?**

Anthropic's Enterprise Frontier Safeguards (EFS), which pairs misuse detection with zero data retention, is available on four platforms: the Claude Platform, Claude Platform on AWS, Amazon Bedrock and Claude on Google Cloud. At the public beta launch, Anthropic said that support in Microsoft Foundry was coming soon.

For two of those routes, the cloud provider is the operator. When EFS is used through Amazon Bedrock or Claude on Google Cloud (Google Managed), the cloud provider runs it, and the end-to-end data flow stays within that cloud's boundary.